**Mid-session agent update (Claude Managed Agents)**

A mid-session agent update in Claude Managed Agents changes a session's `agent.tools` and `agent.mcp_servers` without minting a new version of the agent, which is the reusable, versioned configuration behind the session. The update can cover permission policies and the domain lists of the web tools. It applies to that session alone, and it is a full replacement of the field you send. The session must be `idle` at the time, so a `running` session has to be interrupted first.